Three session events can be produced from the terminal view of `ant beta:sessions connect`, the `ant` CLI command that attaches to an existing Claude Managed Agents session:

| Action in the terminal | Event sent |
|---|---|
| Press Enter | `user.message` |
| Press Esc | `user.interrupt` |
| Answer **Allow tool call?** | `user.tool_confirmation` |

The first carries the typed input, the second interrupts the running agent, and the third reports the decision on a tool call that was waiting for approval.